**From a new MCP tunnel to an archived one, over HTTP**

Bringing a tunnel into existence, giving it a certificate authority (CA) certificate, reading its token, replacing that token later and finally archiving the tunnel can all be done with REST calls. Listing existing tunnels works the same way. On Claude Platform the interface for these tasks is the Tunnels REST API, whose path is `/v1/tunnels`. One step precedes all of them: MCP tunnels are a research preview there, so access must be requested first through https://claude.com/form/mcp-tunnels.